`block.AsAny()` in the Anthropic Go SDK exposes a content block of a Claude API message response in a form that a Go type switch can match. Applied to each element of `response.Content`, where `response` is the result of `client.Messages.New`, it lets the `anthropic.TextBlock` case read the reply from the `Text` field.

```go
for _, block := range response.Content {
    switch variant := block.AsAny().(type) {
    case anthropic.TextBlock:
        fmt.Println(variant.Text)
    }
}
```